Claude Fable models and Claude Opus 5.6 come with a prerequisite on Amazon Bedrock for platforms, the companies that serve Claude to their own end customers. When the end customer doesn't use Enterprise Frontier Safeguards (EFS), the platform must first put its AWS account in the `aws_review` retention mode. This applies in each Region that the platform uses. Retained requests from these end customers are stored and reviewed by Amazon.